**Q: I'm new here and have a couple of questions about MCP Inspector V2. Wednesdays are rough for me, so where do people talk between the weekly meetings?**

Start on Discord. The primary channel of the Model Context Protocol (MCP) Inspector V2 Working Group is `#inspector-v2-wg` on the MCP Discord. For asynchronous discussion, the group uses GitHub Discussions in the `modelcontextprotocol/inspector` repository. If you mainly want to follow progress, the group posts quarterly updates to its GitHub Discussions category. Notes from the weekly Working Sessions are published in the "Meeting Notes — Inspector V2 WG" discussion category of the `modelcontextprotocol/modelcontextprotocol` repository.